# Troubleshooting: Claude signs users in with an unexpected OAuth client, or sign-in fails

This entry covers Claude connector directory listings where Anthropic holds the client secret that you entered in the developer portal (`oauth_anthropic_creds`).

**New connections fail for one organization.** Claude looks for a client in three places and takes the first it finds: a client that an admin in the user's organization entered for your server's URL (for example, when adding it as a custom connector), then your portal client, then a client Anthropic set up for the URL. When the organization's or Anthropic's client ID differs from your listing's, sign-in fails, and Claude doesn't move on to the next candidate. Ask whether an admin entered a client.

**Older connections behave differently.** Some connections, older ones among them, skip your portal client. They use the organization's or Anthropic's client when one exists, and otherwise your server's own Dynamic Client Registration (DCR) or Client ID Metadata Document (CIMD) registration. With no such client and no support for DCR or CIMD, those sign-ins fail.

**Someone added your URL as a custom connector.** The client secret from the portal is never used for a custom connector, even though the URL is the same.

**The organization uses Enterprise Managed Auth.** These sign-ins, which connect an organization's users without a consent screen, don't use the portal client either and have their own registration prerequisites.

**You recently changed the client ID.** The edit is made from the submission detail page at claude.ai/directory/manage, under **Connection & authentication**, with **Edit authentication** or **Author authentication**. A published listing's new client ID waits for a reviewer. Check that the old client still works on your authorization server, since earlier users signed in with it.